How a developer finishes an interrupted batch turn depends on one setting of the original Claude request. With the Resumable Messages beta enabled, the continuation belongs in a later batch, carrying both the resumption token and the paused content. Without it, the paused assistant content goes back in either a batch or a synchronous follow-up request, matching the standard continuation pattern exactly. In both cases the Message Batches API flags the incomplete turn with `stop_reason: "pause_turn"`.